**Ever since I connected Claude Code to my JetBrains IDE, proposed edits pop up in the IDE. I prefer reviewing them in the terminal. Possible?**

Set the global config key `diffTool` to `"terminal"`. This key chooses where Claude Code shows the diff of an `Edit` or `Write` change that it asks you to approve while a VS Code or JetBrains IDE is connected. The default, `"auto"`, opens the diff in the IDE's diff viewer, while `"terminal"` keeps it in the terminal. Save the key in `~/.claude.json`, not `settings.json`:

```json
{
  "diffTool": "terminal"
}
```

`/config` lists it as **Diff tool**, but only while Claude Code is connected to a VS Code or JetBrains IDE.